The IT group at a printing company issues its own certificates, including the one on the mail server. The developer of its order-tracking agents runs self-hosted Claude Managed Agents on Docker Compose and needs the server to accept that certificate for risk detection emails.

He first checks `.env`. If `SSL_CERT_FILE` is already set, he adds the authority's certificate to the file it names. If not, he does the following:

1. Save the certificate as `ca.pem` beside `docker-compose.yml` and run `chmod go+r ca.pem`.
2. Uncomment the mount to `/etc/cma-server/ca.pem` in `docker-compose.yml`. A `cma-server` service with its own `volumes:` list needs the mount there as well.
3. Set `SSL_CERT_FILE=/etc/cma-server/ca.pem` in `.env`.

A server restart follows, and it fails any running check. Every upgrade requires copying `ca.pem` and redoing the `docker-compose.yml` edits before the new stack starts.